Letting each part of an agent evolve independently is a benefit Anthropic attributes to separating four jobs: reasoning, executing, connecting and guiding. Deciding what to do next falls to the agent loop. Execution, with code and a filesystem, belongs to the agent runtime. Reaching external tools and data sources is the job of MCP servers. Domain expertise and procedural knowledge come from a skills library of Agent Skills. Taken together, these four layers form what Anthropic calls the emerging agent architecture.